**Q: Smallest prompt Claude Haiku 5.5 will cache?**

The minimum cacheable prompt length on Claude Haiku 5.5 is 512 tokens. On Claude Haiku 4.5 it was 4,096 tokens.

The difference shows up for prompts that fall between those two lengths. A 900-token routing prompt that sets `cache_control`, for example, was too short to be cached on Claude Haiku 4.5 and is cached on Claude Haiku 5.5. If your requests already include `cache_control`, no action is needed. The lower minimum applies to prompts that set `cache_control`, so add the field to mid-sized prompts where you previously left it off. Anything under 512 tokens is still below the minimum on Claude Haiku 5.5.